**Q: Inherited a chatbot that calls Claude Haiku 4.5. The previous owner left a note that just says "upgrade Haiku?" Upgrade to what, though?**

The note almost certainly means Claude Haiku 5.5, which is the current model in the Haiku line. Claude Haiku 4.5, the one your chatbot uses, came before it and is now labeled legacy. Anthropic still serves Claude Haiku 4.5, but its advice to anyone on that model is to consider migrating to Claude Haiku 5.5. Before you swap anything, read the Claude Haiku 5.5 migration guide. It lays out what changes when an application moves from Claude Haiku 4.5 to Claude Haiku 5.5, so you can see what your chatbot needs.